# Availability, approval and confinement of tools in the Claude Agent SDK

An agent that runs unattended needs its tool access settled in advance. In the Python Claude Agent SDK, two fields of `ClaudeAgentOptions` do different jobs. `tools` decides which built-in tools exist for the agent. `allowed_tools` decides which tool calls run without a permission prompt. The Claude Cookbook's scheduled repository reviewer uses both:

```python
# repo is an absolute Path
tools=["Read", "Glob", "Grep"],
allowed_tools=[f"Read(/{repo}/**)", "Glob", "Grep"],
permission_mode="dontAsk",
```

The `tools` list is what makes the reviewer read-only, because no write tool is on it.

`permission_mode="dontAsk"` never prompts, and it denies anything that was not pre-approved. The `auto` mode also avoids routine prompts, but a model classifier approves or denies each call at runtime. The reviewer picks `dontAsk` so that its tool surface stays fixed to the allow rules.

The three grants differ in reach. The `Read` grant names the repository path, so under `dontAsk` a read elsewhere is denied and comes back as a tool error. Because `repo` is absolute, the rendered rule begins with a double slash. With a single leading slash the rule would match nothing and every read would be denied. `Glob` and `Grep` are bare grants, which approve the whole tool.

Claude Code applies `Read` rules to `Grep` and `Glob` only on a best-effort basis. To avoid depending on that coverage, the reviewer registers a PreToolUse hook, a callback that inspects a tool call before it runs. The hook, named `deny_reads_outside_repo`, is what confines the two search tools to the repository.

Reads also follow the file access of the user that runs the job. Deploy the reviewer under a user whose access is limited to what the review needs.